Employees at a hotel group ask an internal Claude assistant about vacation rules and uniform allowances. The assistant calls a lookup function on the company's own server, and the function returns handbook chapters as plain text. Staff keep asking where an answer came from, so the developer has been prompting Claude to add "according to chapter such-and-such" by hand.

A client-side tool is one that the developer's application runs itself, sending the output back to Claude as a tool result. The handbook lookup is such a tool. On September 3, 2025, the Claude Platform launched support for citable documents in client-side tool results. The lookup function's result can therefore carry each handbook chapter as a document that Claude is able to cite, rather than as loose text with attribution left to prompt wording. Anthropic's "Handle tool calls" guide covers the feature.